**Q: Same family, one version back: will `claude-mythos-5-1` do as the advisor when Claude Mythos 5.2 runs the task?**

It won't. In the advisor tool (beta), the model running the task is called the executor, and at versions 5.1 and 5.2 a Claude Fable or Claude Mythos executor takes advice only from a Fable or Mythos model of its own version or a later one.

For a 5.2 executor, that leaves two advisors: `claude-mythos-5-2` and `claude-fable-5-2`. A 5.1 executor has four: those two, plus `claude-mythos-5-1` and `claude-fable-5-1`. Your combination is valid the other way around, with Mythos 5.1 as the top-level `model` and `claude-mythos-5-2` in the `advisor_20260301` tool definition. As you wrote it, the API returns a `400 invalid_request_error` that names the pair.